Two workloads in the same Kubernetes cluster can receive tokens from one provider, so Anthropic needs a way to tell them apart when they federate with the Claude API. The signed JWT carries both pieces of information. A subject value such as `system:serviceaccount:prod:worker`, along with other claims, pins down the individual workload, and a separate claim states which provider signed the token. In Workload Identity Federation, the workload is named by `sub` plus those other claims, and the provider is named by `iss`.